**Genuinely curious: is an embedding model basically a lookup table of word vectors, or is there more going on? I'm weighing Voyage AI for the retrieval side of a Claude app.**

There is more going on. Voyage AI embedding models are neural networks, and like generative models they use those networks to capture the semantic context of a text and compress it. The result is an embedding, a list of numbers that lets you measure how close two texts are in meaning. Voyage AI's researchers optimize every component of that process, including the model architecture, the data collection, the loss functions and the selection of optimizers. Anthropic has no embedding model of its own, and Voyage AI by MongoDB is one provider among several, so assess a few vendors against your use case.